In her first week running her university's Claude deployment, an IT manager went looking for a record of account activity, a way to download user data, and thumbs feedback on responses. She found none of the three and suspected the setup had failed. Nothing was broken. On Claude for Education, three capabilities start out switched off: Primary Owner Data Exports, Audit Log, and Thumbs Feedback. This is Anthropic's default approach for the product. The Primary Owner is the person the university's organization designates to manage Claude for Education accounts and their data. If the university has a legitimate need to access data, that person must reach out to Anthropic support to request and enable access. The IT manager's next step was to find out whether she or a colleague held the Primary Owner role.